**We don't keep this plugin in git or npm. Our build produces a zip, and an internal tool can also lay the files out locally. Can a Claude Code marketplace handle either?**

Both cases have a plugin source type that you set in the entry's `source` object in `marketplace.json`.

For the zip, use `archive`. Its fields are `url` and `sha256`, and Claude Code fetches the zip archive over HTTPS.

For the internal tool, use `command`. Its fields are `command`, `timeout`, and `mode`. Claude Code runs the command on the user's machine and takes the directory that the command prints as the plugin.

Each of these exists only as a plugin source, so neither can be used to fetch the marketplace file itself.